Devin, a warehouse shift lead, has heard that he could check leave balances and look up colleagues from Claude, since his employer runs its HR records in UKG. He wants to know who at the company can get this bought.

The product is UKG Anywhere, listed in the Claude marketplace as UKG Anywhere for Claude, a plugin that brings HR and workforce data into Claude via the UKG MCP server. Its listing states the purchasing route in one line: "To purchase UKG Anywhere, UKG customer administrators can request purchase". The people named there are administrators at organizations that are UKG customers. Devin's practical step is to find the UKG administrator at his own company and ask that person to request the purchase.